Twinkle Hub, the Claude marketplace listing for government and parliamentary open data from seven jurisdictions, exposes three tools. Their names, as the listing gives them, are:

```
discover_tools
execute_tool
inspect_tool
```

The same listing describes the service as one queryable interface over legislation, court rulings, parliamentary records and procurement.